**Q: Is there a switch in the Claude Messages API that forbids tool calls for one request? I've been adding "please don't use tools" to the prompt and it feels hacky.**

There is a parameter for it. The Messages API's `tool_choice` parameter gained a `none` option on February 27, 2025, and choosing it prevented Claude from calling any tools. That replaces the polite instruction with an API-level setting.

A related change landed the same day: requests containing `tool_use` and `tool_result` blocks were no longer required to provide any `tools`. Both are useful when a conversation already holds tool activity and you want the next reply to come without another tool call.